**Feeding short-lived inference tokens to Claude Desktop on 3P**

Inference tokens that expire need something to produce a fresh one on demand. Claude Desktop on 3P handles this by running a program on the user's own device, reading the token it writes to stdout, caching that token for a configurable time, and executing the program again at expiry. The token authenticates the app to its configured inference provider. You provide this program yourself, and it is called a credential helper.